**What an eval grader should reward**

An eval grader turns an output into a score, whether by exact match, unit test, end-state check or LLM judge. Its target should be an answer that is correct and appropriately grounded, however the model got there. A grader that insists on one exact sequence of tool calls, one phrasing or one intermediate step will fail a Claude application that solved the case in a different but valid way, so the trajectory should not be dictated.